A freelance translator keeps a text file of snippets pasted from old Claude conversations so she can find earlier terminology decisions. Chat search replaces that file.

Searching past chats is available on paid plans (Pro, Max, Ultra, Team and Enterprise) on the web, Claude Desktop and Claude Mobile, and it is on by default once rolled out to an account. She asks naturally, for example "What did we discuss about [topic]?", and Claude runs a search using Retrieval-Augmented Generation (RAG) that appears as a tool call in the current chat. A search covers all chats outside projects, while searches of project conversations are limited to each specific project. Incognito chats are never searched. On an Enterprise plan, past chats can't be searched if the organization uses customer-managed encryption keys, because conversation content is encrypted.